**A user comes back the next day**

Yesterday a Claude Managed Agents (beta) agent drafted a migration script and went idle. Today the user has another request about it. Because the session still exists between interactions, the application only has to look up the ID it saved and send the request there. The event for that is the regular `user.message`, delivered in Python through `client.beta.sessions.events.send`:

```python
client.beta.sessions.events.send(
    session.id,  # in production, the stored ID
    events=[
        {
            "type": "user.message",
            "content": [
                {"type": "text", "text": "Now add a rollback step to the script."},
            ],
        },
    ],
)
```